**I'm new to this. In my terminal, Claude Code picks up API keys from my environment. How does Claude in Slack get the keys it needs?**

With Claude Tag, an admin provisions secrets and API keys as channel connections. A connection is an admin-configured link between a Slack channel and an external service, and it holds that service's credentials. The credentials are added to requests at the network layer, outside the sandbox where the session runs. The keys in your own shell environment never load, since a Claude Tag session can't read your machine. When a task needs a key the channel doesn't have yet, ask an admin to set it up as a connection.